**I have access to a tool myself, so Claude should be able to use it when I tag it in a channel, right?**

Your own permissions don't predict that. Claude Tag sets access per Slack channel rather than per person, so the way to find out is to ask in the channel:

```
@Claude what can you access from this channel?
```

Claude lists its current reach. If something is out of reach, that channel was not granted access to it. A different channel may have the access, and an Owner or a Claude Tag admin of your Claude organization can add it. Connectors on your personal claude.ai account are a separate matter: Claude uses them in a channel only for your own tasks, after you allow it.